The `thinking` field is optional in a Messages API request to Claude Haiku 5.5, but omitting it does not mean no thinking. Adaptive thinking stays on until the request disables it:

```json
"thinking": { "type": "disabled" }
```

For a workload that ran on Claude Haiku 4.5 without thinking, or with a small budget to save tokens, the migration path is a lower effort level in `output_config.effort`. At a lower level Claude Haiku 5.5 thinks less, and it can skip thinking altogether on simpler requests.